A browser family such as Edge and a major version are the most that certain Claude for M365 events retain from the browser's user agent. Both values accompany events for a database of the Office add-in being created, opening slowly, opening without its tables, refusing to open, or being dropped by a page until reload. A failed read, save, or delete of saved chat history reports the family. Most events in Outlook also state which Outlook app is running. All of this belongs to the Outlook app and browser details on usage events.